**Q: Beginner question! My little Java command-line tool submits a Claude batch and then exits. How do I make it stick around until the work is done?**

Add a polling loop, which means checking the status at intervals. With the Message Batches API in the Anthropic Java SDK, you pause, fetch the batch again by ID, and repeat until its status is `MessageBatch.ProcessingStatus.ENDED`:

```java
while (!batch.processingStatus().equals(MessageBatch.ProcessingStatus.ENDED)) {
    Thread.sleep(60_000);
    batch = client.messages().batches().retrieve(batch.id());
}
System.out.println("Succeeded: " + batch.requestCounts().succeeded());
```

`batch` starts as the `MessageBatch` returned by `create(...)`. `Thread.sleep(60_000)` waits 60 seconds between checks, and assigning the result of `retrieve` back to `batch` is what gives you the current state. Once the loop exits, `batch.requestCounts().succeeded()` tells you how many requests succeeded.